Honk V2 is the name Spotify gave to the release of its code-change automation tool that Niklas Gustavsson announced during his Office Hours conversation with Boris Cherny. "So today we released what we call V2," said Gustavsson, Spotify's Chief Architect and VP of Engineering. He suggested the label understates the history, estimating that in reality it is "V8 or something like that." The gap exists because the team did many iterations on Honk without keeping track of them.